**Q: How do I start the Verifiable React todo app from anthropics/cwc-workshops, and which port does it use?**

Work from the `how-we-claude-code/phase-3-verify` folder and use Bun:

```sh
bun install
bun run dev          # app on http://localhost:5199
                     # dashboard on http://localhost:5199/verify
bun run verify       # run the full verification matrix headlessly (vitest + jsdom)
bun run typecheck
```

After `bun install`, the command `bun run dev` serves the todo app at http://localhost:5199, and the verification dashboard is at http://localhost:5199/verify. To run the full verification matrix headlessly, use `bun run verify`, which relies on vitest and jsdom. Type checking is a separate command, `bun run typecheck`.